**I'd like a different model to judge whether my Claude Code `/goal` is done. Is there a setting that affects just that evaluator and leaves everything else alone?**

You can change the model by setting `ANTHROPIC_DEFAULT_HAIKU_MODEL`, but the effect is wider than the evaluator. `/goal` evaluation runs on Claude Code's small fast model, and Claude Code reads this variable everywhere that model is used. Once it's set, the `haiku` alias resolves to the model you named, and session title generation and some other background tasks run on it as well. Pick a model you're happy to have behind all of those uses, and remember that evaluation tokens are billed on top of main-turn spend.